**Personal Meeting ID (PMI) in the Zoom API**

The Personal Meeting ID, or PMI, is an ID that Zoom users can create meetings with. When they do, two identifiers come into play, as the partner-built Zoom plugin's API Architecture guide explains. The Zoom API response contains a unique meeting ID, yet webhook events for that meeting still reference the PMI. For PMI-based meetings, the guide says to pass the PMI when an API endpoint needs an ID.